Sign-in links still reach members of a Claude Enterprise organization after an Owner shuts off Anthropic's emails about new features, tips, and occasional offers. So do account, security, billing, and legal emails. All of these are transactional notices, a category that keeps arriving when the "Email updates from Anthropic" setting is off, so an Owner who turns the switch off doesn't cut members off from them.